A wedding caterer spends her days in a kitchen, away from her inbox, and keeps discovering loose ends at night. She wants a helper that raises things with her first, finishes jobs while she cooks, and asks before doing anything important in her name.

Anthropic's Claude Duet is an app in which Claude works as a proactive agent, meaning that it starts the conversation instead of waiting for a prompt. Anthropic describes four behaviors: Claude Duet comes to the user with what needs their attention, completes the tasks it is given, keeps working when the user steps away, and checks with the user before acting on their behalf. That check covers important actions such as sending an email or making a purchase. Anthropic notes that it won't always ask first, for example when it runs a task the user has scheduled.